**Empirical evaluation: five methods, three yardsticks**

An empirical evaluation, built on defined success criteria, shows whether a legal summarization prompt for Claude is production ready. It should be systematic and combine quantitative with qualitative methods. The candidate methods differ in what they measure against. ROUGE scores, BLEU scores and contextual embedding similarity compare the generated text with reference summaries. LLM-based grading has a large language model (LLM) score the text against a rubric. Human evaluation depends on the judgment of legal experts.